Essential telemetry in Claude Desktop means crash and error reports, and non-essential telemetry means product analytics. Neither contains prompt or response content. In an Enterprise Admin Console deployment, Anthropic stores both kinds unless they are turned off on the **Telemetry & updates** page. In Claude Desktop 20.3155.0 or later, the app also sends no crash or error reports if the organization has certain data terms, such as zero data retention.